A paralegal on a breach-of-contract case opens the element spreadsheet and sees a mix of white, yellow, orange and red cells. He wants to know which ones call for more work. The litigation-legal plugin's /claim-chart skill, from Anthropic's claude-for-legal repository, colors cells by state, and its civil mode uses four colors. White marks `supported`. Yellow marks `partial` or `disputed`. Orange marks `needs-discovery`. Red marks `gap`.

The orange and red rows are collected on the spreadsheet's `_gaps` sheet, each with a note of what is still needed. Patent mode uses the same four colors with some state names changed: white for `mapped`, yellow for `construction-dependent`, `partial` or DOE, orange for `needs-evidence`, and red for `not-found`. A yellow `partial` cell is meant to tell the attorney what part is missing.